A head of research is deciding whether to let his team spend weeks building AI workflows on a commercial real estate data connector. His concern is that the provider will add features later and the team's work will have to be redone.

Trepp speaks to this for TreppMCP, its connector on the Claude marketplace. The company says it is continuously extending the connector across all three of its layers, which are data, knowledge and analytics. It also says that new tools plug into the same framework as the existing ones. The consequence, in Trepp's words, is that "the workflows you build today carry forward as coverage deepens." The head of research can weigh that statement from Trepp when he judges whether the team's investment of time will last.